**Code sessions under the Locked down profile**

Code sessions in Claude Desktop on third-party (3P) still make outside connections when the Locked down security profile is applied. That profile is the example configuration for air-gapped or maximally restricted environments. Two connections are involved: the app reads pull request status from GitHub, and it fetches from the repository's `origin`. For the GitHub read, the app relies on the user's own `gh` sign-in.